A data scientist still uses claude.ai now and then, and imports new history into Claude Desktop on third-party (3P) every few weeks. Last month he folded a same-named imported project into his own with **Merge into existing**, and he wonders whether each new import will make him sort out the duplicate again.

After a merge, later imports from the same source go into the existing project as well. They don't bring files for the duplicate.

There are two exceptions. For an import from a folder he added, Claude Desktop asks again. For a Claude Desktop export, the export file used to take data to another device, it also asks again unless he clicks **Import as my own** each time.